# Maintenance log: forward proxy cutover for the `tunnel-east` install

**System:** Claude Enterprise MCP tunnel, Helm, install name `tunnel-east`. **Goal:** send the stack's connections to Anthropic through our HTTP forward proxy and drop the direct route. The forward proxy was added earlier under `mcpServers` in the chart's egress policy.

**Entry 1.** Ran the `doctor` command of the tunnel client (the component that connects to Anthropic) on each gateway pod. Every pod uses the forward proxy. That result was the gate for the next edit, because finishing the egress policy on a running stack removes the pods' direct route to Anthropic.

**Entry 2.** Edited `values.yaml`. Gave `networkPolicy.egress.anthropic` the IP ranges and the port of the forward proxy. Removed only the forward proxy from `networkPolicy.egress.mcpServers`, then applied the change.

**Entry 3.** Checked readiness. The commands normally carry `mcp-tunnel`; this install has another name, so `tunnel-east` takes its place.

```bash
kubectl -n tunnel-east get pods -l app.kubernetes.io/component=gateway
```

A Helm install needs `2/2` under `READY` for each pod, in addition to a passing log. All pods met that.

**Entry 4.** Filtered the log of the `tunnel-client` container across the pods labeled `app.kubernetes.io/component=gateway`.

```bash
kubectl -n tunnel-east logs -l app.kubernetes.io/component=gateway -c tunnel-client --prefix --tail=-1 |
  grep -E "relay authenticated|at capacity"
```

The `relay authenticated` lines listed our route names, and the output had no `at capacity` line.

**Entry 5.** The log check is not the last part of verification, so we went on to test the tunnel with a tool call before closing the window.